**Q: My understanding is that the summary at the top of a Business Pulse is three facts ranked by importance, and that some of the later parts get their own traffic-light color. Is that right?**

Yes, on both counts. In the business-pulse output template of Anthropic's Small Business plugin, the TL;DR lists the three most important number-backed facts, with the most important first. The template's example of a lead item is "Cash balance USD 84k, down USD 6k WoW — two large vendor payments cleared," where WoW means week over week. Three headings carry a green, yellow or red status of their own: Cash & Finance, Revenue & Sales and Pipeline. These sit alongside the overall status shown under the report's title.